**Questions and answers on the Building blocks code-along**

*What is it?*
Building blocks is a folder named `building-blocks` in `anthropics/cwc-workshops`, the GitHub repository of materials from Anthropic-run Code with Claude workshops. It holds six short programs, each covering one Claude developer platform feature, in the order the session covers them: code execution with the Files API, programmatic tool calling, tool search, the advisor tool, effort, and the memory tool with context editing.

*Does the repository take contributions?*
No. The workshop materials are not maintained and are not accepting contributions.

*What is Sutro?*
Sutro is a made-up San Francisco robotaxi company whose story runs through all six programs. The code can be used without the story, and users can substitute their own data.

*What does `03_tool_search.py` show?*
It defines sixty admin tools, each marked `defer_loading: True`, alongside the tool search tool. None of the sixty is in Claude's context at the start. The output labels three stages: `search →` is Claude querying the catalog, `loaded →` lists the only definitions that entered the context, and `call →` is the call to the right tool. The last line gives a token comparison.

*How large can a tool search catalog be?*
The Building blocks README says tool search is generally available for catalogs up to 10,000 tools.

*What does `05_effort.py` compare?*
It runs a single prompt containing five planted mistakes on a single model, once at `low` effort and once at `high`. The things to compare are seconds, output tokens and whether `low` missed anything on that run. Setting `LEVELS` to `("medium", "xhigh")` is the suggested variation. Effort is generally available, and the README advises reaching for it before reaching for a different model.